**Limiting how many subagents run at once in Claude Code**

To keep a single message from launching an unbounded number of background agents, Claude Code 2.1.217 placed a ceiling on concurrently running subagents. That ceiling is 20 by default. It limits how many subagents are running at one moment, and users who need a different number can override it. The override is the environment variable `CLAUDE_CODE_MAX_CONCURRENT_SUBAGENTS`.